**Q: I just want Claude to follow some special instructions in one Slack channel. I need a Claude Tag Bundle for that, correct?**

You don't. Instructions meant for a single Slack channel, or a single workspace, belong in the Claude Tag settings, so change those. A Bundle is a named set of access, such as repositories and credentials, and its optional instructions are shared by every place where it's attached. They are separate from the instructions that a channel or workspace has of its own. If your organization already uses Terraform, you can manage Claude Tag that way too. The Claude Tag API itself is a beta for Claude Enterprise organizations only.